Before his design team installs anything new in Claude, Juma Tanaka likes to know what it adds. A colleague who builds museum exhibit panels has asked for a way to find pictures and audio, and suggested the Shutterstock plugin. Juma wants to see which tools come with it.

He finds the answer on the plugin's listing in the Claude Marketplace, at https://claude.com/marketplace/plugins/shutterstock. Under the heading "Tools", the listing names exactly one:

```
search
```

No other tool appears there. The same listing describes the plugin as a way to "Search and download premium images, videos, music, and sound effects for any project". Juma can tell his colleague that the Shutterstock listing shows a single tool, `search`, and that the plugin is added through the "Add to Claude" link on that page.